"How Miro's champions run their week with Claude Cowork" is a customer Q&A published by Anthropic. It features three employees of Miro, the company building a collaborative workspace where agents and teams converge: Kate Hostetler, Senior Product Marketing Manager; Nicole Judson, Influencer Marketing Manager; and Betty Woods, Scaled Success Lead for Global Programs. The things that Miro's champions built with Claude Cowork included an influencer content reviewer, an automated project tracker and a thought partner for half-formed problems.